An in-house developer at a logistics company has already raised the timing values on her Zoom listening bot, yet it still closes with "Keep-alive timeout" when it runs inside the office network.

Timing is not the only suspect. The partner-built Zoom plugin's RTMS Bot guide, in Anthropic's knowledge-work-plugins repository, gives two more checks for this error in a Real-Time Media Streams (RTMS) bot, which keeps its media WebSocket going by sending keep-alive pings.

One is to verify that the ping/pong implementation is correct, which means reviewing the bot's own code for these messages. The other is to check that a firewall or proxy is not blocking WebSocket pings. These come after the guide's advice to increase `keepalive_timeout_ms` for network congestion and `keepalive_interval_ms` for an overloaded server.